**Q: Last time I checked, vendor SDKs were thin wrappers. If I adopt Anthropic's PHP SDK, will I be writing retry loops and stream handling by hand?**

No. Anthropic's PHP SDK has built-in support for retries and for streaming, and that is true of every Anthropic client SDK for the Claude API. The shared set of built-ins has four items: streaming, retries, error handling, and OpenTelemetry tracing. You get them whether you work in Python, TypeScript, C#, Go, Java, PHP, Ruby, or Rust (whose SDK is in beta). Each SDK also provides type safety and an interface that is idiomatic to its own language. In PHP, for example, that means value objects and the builder pattern.